**Q: Why not just set the one-hour cache lifetime on every Claude API request? Is there a downside?**

The downside is the write price. Creating a prompt cache entry costs 1.25× the base input price with the default 5-minute TTL (time to live), and 2× with the 1-hour TTL, which you request like this:

```json
"cache_control": {"type": "ephemeral", "ttl": "1h"}
```

What the longer TTL buys is survival through quiet periods. If your traffic comes in bursts, the entry can still be there when the next burst starts. Because the write is more expensive, though, the entry has to be read more times before it pays for itself.